Lowering effort can roughly halve cost while taking a large share of accuracy with it. On Anthropic's internal agentic-coding benchmark, a move from `high` to `medium` brought the cost per attempt to about 48% of the earlier figure and lost about 15 points, landing at 62.7% for $0.16 USD per attempt. The model was Claude Sonnet 5.5 running alone, whose default effort is `high`.